# Post-test review: a shared folder behind `file_upload`

This review describes a hypothetical security exercise on an executor for Claude's browser use tool (`browser_toolset_20260801`). The executor is the application code that carries out each member call in a real browser.

**Setup.** A team needed to attach invoices to a vendor portal, so it enabled `file_upload` through `configs`. That member places files directly on an `<input type="file">` element, a more reliable route than steering a native file chooser. It accepts only a reference as `target`, since the call has to identify the exact element, together with `paths`, `document_ids`, or both. To save effort, the team pointed uploads and browser downloads at one folder and checked paths with a string prefix.

**Finding 1.** A tester replayed a call whose path began with the allowed folder and then climbed out with `..` segments. The prefix check passed it. Because Claude composes these paths while reading untrusted pages, such a gap lets a malicious page steer any file the executor can read to a site under its control.

**Finding 2.** A test page triggered a download, and the downloaded file was immediately eligible for upload. Sharing the download directory has this effect on every file a page makes the browser fetch.

**Corrections.**

1. The executor now resolves each path fully, following symlinks and `..`, before comparing it.
2. Anything outside a dedicated, allowlisted upload directory is refused, and that directory contains only the task's files.
3. Downloads land somewhere else.

**Background.** `file_upload` ships disabled, as does `javascript_exec`, because both expand what a manipulated page could make Claude do. The other two optional members, `read_console` and `read_network`, are off because some automation stacks can't supply those logs and because they let more page-controlled content reach Claude.